Seeing `********` in an MCP Inspector CLI error means a value was marked secret by the Server Card, the JSON document describing the remote server. The masking covers input errors and the error envelope of later failures, including a secret embedded in the URL path. Input errors exit `1` and have three causes: a required input left out (each is listed with the flag that supplies it), a value not among the card's `choices`, and an undeclared `--card-var`. All of this applies to runs that connect with `--server-card`.